**Q: Do I have to go through a sales call to buy Claude Enterprise? I assumed that was the only route.**

No, a sales call is optional. Anthropic offers the Claude Enterprise plan in two ways. The self-serve route lets you purchase directly online, at claude.ai/create/enterprise, with no sales involvement. The sales-assisted route has you work with Anthropic's Sales team, reached through claude.com/contact-sales, for advanced options and dedicated support. Both routes include the same features and the same seat pricing, but they differ in how you purchase, pay, and manage the plan. For example, self-serve has a minimum of 20 seats, while sales-assisted has a minimum of 50.